# How to give each Claude Code self-hosted session credentials scoped to its creator

Self-hosted environments, in public beta on Team and Enterprise plans, run Claude Code cloud sessions on your infrastructure through a runner process. A wrapper script, set with `--exec-path`, runs in place of the Claude Code binary and can fetch credentials before the session begins.

1. **Read the session JWT.** The `self-hosted-runner decode-token` subcommand reads the token's claims. It looks for the token first in an argument, then in `CLAUDE_CODE_SESSION_ACCESS_TOKEN`, then on stdin. Behind a self-hosted Agent Proxy, it needs a runner that registers directly.
2. **Extract the stable Anthropic user ID** from `act.sub`.
3. **Exchange that ID** for short-lived credentials, such as AWS credentials, using your own helper.
4. **Exit 1** if either step fails. Otherwise `exec` into Claude Code.

```bash
#!/bin/bash
CREATOR_SUB=$("$CLAUDE_RUNNER_CLAUDE_BIN" self-hosted-runner decode-token \
 | jq -re '.act.sub // "" | select(startswith("user:"))') \
 || { echo "decode-token: verification failed or no human creator" >&2; exit 1; }

creds=$(your-sts-helper assume-role --subject "$CREATOR_SUB") \
 || { echo "credential exchange failed" >&2; exit 1; }
eval "$creds"

exec "$CLAUDE_RUNNER_CLAUDE_BIN" "$@"
```

Here `your-sts-helper` stands for your own exchange tool.

Keep the `-e` in `jq -re`. When a claim gates an auth decision, it makes an absent claim exit non-zero, whereas `jq -r` would hand the literal string `null` to the next command.

The `user:` filter admits human creators only. Sessions created by an organization service identity, such as bot and agent sessions, carry an `agent:` subject, so this script refuses them. If your environment serves those sessions, decide explicitly whether the wrapper falls back to a default credential for them instead of exiting.